**Q: I'm new to this plugin and want to compare planned against actual run times on our jobs. Where would Claude for Manufacturing get that from Infor M3?**

Operation standards and actuals come from `PMS100MI_LstOperations`. The Claude for Manufacturing plugin uses its fields `SetupTime` and `RunTime`, along with `UsedLaborSetupTime`, `UsedLaborRunTime` and `ScrappedQuantity`, among others. It never uses `RunTimeHours`, which the plugin warns is not hours. Until the plant profile records M3's time unit, operation times are reported as read, with the unit unconfirmed, and are not costed.

The work orders themselves are read with `PMS100MI_SearchMO` and `PMS100MI_Get`, which correspond to the `workorder` record in Oracle NetSuite. Materials on a work order come from `PMS100MI_LstMaterials`, which gives the component item and quantities.